**Q: We launch a campaign next week and expect roughly double our committed Priority Tier tokens per minute on the Claude API. Will half the requests fail?**

Going over committed capacity doesn't by itself cause failures. Requests beyond your commitment automatically fall back to standard tier, the default tier with best-effort availability, and are prioritized alongside all other requests. That overflow is outside Priority Tier's 99.5 percent uptime target. Look at your regular rate limits too: requests assigned Priority Tier draw from both priority capacity and those limits, and a request that would exceed the rate limits is declined. During the campaign, `usage.service_tier` in each Messages API response shows which tier served it. Service tiers are legacy, so more committed capacity can't be purchased.